The lead of a small agency has three developers who each prefer a different AI tool: one works in Claude, one in Cursor and one in Grok. All three maintain Vuetify sites, some on version 3 and some on version 4, and he wants them to draw on the same reference material.

One server covers all of them. Vuetify MCP, the official hosted Model Context Protocol (MCP) server for Vuetify, gives Claude, Cursor, Grok and other MCP clients live, queryable access to:

- Vuetify 3/4 component and directive APIs
- installation and feature guides
- FAQs and release notes
- v3→v4 upgrade guidance
- the Vuetify0 (headless) composable/component surface

Each developer points their own client at the hosted endpoint, https://mcp.vuetifyjs.com/mcp, and queries the same material there.